Archiving a workspace on Claude Platform is permanent, with no way to undo it. The action affects API keys in two ways. Every Developer API key created for that workspace is archived within seconds. Keys scoped to the organization, which choose a workspace by sending a workspace ID header on each Claude API request, lose the ability to act in the archived workspace.